**Q: Our plugin repo is on Azure DevOps, and its clone URL doesn't end in `.git`. I figured Claude Code marketplaces need either GitHub or a `.git` URL. Are we stuck?**

You aren't. The `url` plugin source in `marketplace.json` fetches any git repository by URL, and a `.git` suffix isn't required, so Azure DevOps and AWS CodeCommit URLs work as written. The value must be a full git URL starting with `https://`, `http://`, `file://`, or `git@`. This type doesn't accept `owner/repo` shorthand.

```json
{
  "name": "formatter",
  "source": {
    "source": "url",
    "url": "https://gitlab.example.com/your-group/formatter.git",
    "ref": "main"
  }
}
```

The name `url` also exists as a marketplace source type, where it means a direct link to a `marketplace.json` file instead of a git repository.